`GET /v1/compliance/organizations/{organization_id}/security_posture` is the Compliance API route on Claude Platform that returns Security posture results, meaning the evaluated security controls of an organization. One call covers exactly one organization, and the response arrives whole, without pagination. Nothing sits beneath this path: the endpoint offers no subresource for an individual control and none for a summary.